One consultant, two clients: a pet-supply shop whose chatbot runs in a Claude Console organization, and an engineering firm whose staff use Claude Enterprise. She is writing one tool to keep both clients' permitted networks current and asks each for "the admin credential."

The answer differs, because the credential for the Claude Admin API's IP allowlist feature (beta) depends on the type of organization. The Console organization uses Admin API credentials, several of which can read the list, with an access token for replacing it. Had the shop been on an individual Console account, it would first have to set up an organization.

At the engineering firm, the primary owner creates an Enterprise Admin API key in claude.ai, inside the organization whose list the tool manages. That key reaches only that organization's list and needs a suitable scope, such as `write:ip_allowlist` for changes.